"Shuffling chairs…" and "Separating feuding cousins…" are canned messages that a wedding seating planner rotates on a timer while Claude reasons. The developer wants lines that reflect what Claude is really doing.

Thinking titles fit: they are short status lines, in beta on the Messages API, that stream while Claude thinks. Three things are required: a streamed request, `thinking.display` set to `"titles"`, and the `thinking-display-titles-2026-12-01` beta header. With the Python SDK and Claude Opus 5.6:

```python
client = anthropic.Anthropic()

with client.beta.messages.stream(
    model="claude-opus-5-6",
    max_tokens=16000,
    betas=["thinking-display-titles-2026-12-01"],
    thinking={"type": "adaptive", "display": "titles"},
    messages=[{"role": "user", "content": "Propose a method for seating 140 guests at 16 tables."}],
) as stream:
    for event in stream:
        match event.type:
            case "thinking":
                print(event.thinking, end="", flush=True)
            case "text":
                print(event.text, end="", flush=True)
```

Leaving out the header produces a 400 error. Without streaming, the API treats `"titles"` as `"omitted"`. A thinking block can have no titles at all, so the planner keeps its own indicator on screen until one arrives.